**So I signed up for my paid Claude plan on my iPhone, through the App Store, and it's still running. Now my dad has sent me a Claude gift subscription. Can I redeem it today, and if not, am I going to lose it?**

You can't redeem it yet. Anyone with an active Claude subscription through the iOS App Store or Google Play Store has to wait until that mobile subscription ends before redeeming a gift subscription. Your gift won't expire while you wait, and you can redeem it once the App Store subscription is over. When that time comes, do it on the web, using the gift email or link or claude.ai/gift/redeem, because gifts can't be redeemed in the Claude mobile app.